**`deployment/mcp-tunnel` restart and the gateway pod check**

```bash
kubectl -n mcp-tunnel rollout restart deployment/mcp-tunnel
kubectl -n mcp-tunnel get pods -l app.kubernetes.io/component=gateway
```

The first command, run in each cluster, makes a Helm install of a Claude Enterprise MCP tunnel stop serving the old server certificate you supplied, after a certificate from the new certificate authority (CA) is deployed. The second lists gateway pods. You are done only when the rollout has ended and that list contains no old pod. Both assume the install is named `mcp-tunnel`.